Who checks the container image, confines the running tools, and controls how long tool output is kept on your systems? For a Claude Managed Agents environment on infrastructure you control, Anthropic is unable to do any of the three. Image and supply chain verification, sandboxing of tool execution within your container, and retention enforcement after output lands on your side are all outside its ability. The environment type with these limits is `self_hosted`, the self-hosted sandbox.